Account managers at an advertising agency keep copying Slack threads and shared documents into Claude by hand before asking for client summaries. Their admin, who is rolling out Claude Cowork on Claude Enterprise, wants to end the pasting but can't set up every tool at once.

Connectors fit this need. They let Claude Cowork, the feature for delegating multi-step work, reach into tools such as Slack, Google Workspace and M365, so Claude can read, search and act on real work data. The admin configures them in the admin console under the organization's connector settings, after role-based access controls are in place.

The priority goes to the connectors that match where people already work, which for this team means Slack and Google Workspace. Users who can connect to their everyday tools from day one generate fewer support requests and onboard faster.